# How to remove a skill in claude.ai or the Claude desktop app

A skill is a directory of instructions, scripts, and resources that Claude loads to handle a specific task. You can remove one you no longer want, but the result depends on how the skill reached your list, so check its origin first.

**What removal does**

- **You created or uploaded the skill.** Removal deletes it, and everyone you shared it with loses it as well. If you might want to upload it again, open the menu at the top of the skill's page and select **Download** before you go further.
- **Someone shared the skill directly with you.** Removal turns it off. It remains in your list, where you can turn it on again.
- **You added the skill from the directory.** Removal takes it off your list, and you can add it back later.

**Steps**

1. Open the skill. In claude.ai, go to your skills at claude.ai/customize/skills/yours. In the desktop app, select **Customize** in the sidebar and then **Skills**. If the sidebar shows **Plugins** instead, select that.
2. Open the menu at the top of the skill's page and select **Remove** or **Delete**, whichever appears.
3. Confirm by selecting **Remove** or **Delete** in the dialog.

**Skills that can't be removed**

These steps don't work for a skill that is part of an installed plugin. They also don't work for a skill that your organization requires or manages.